Success criteria are the standards used to assess how well Claude performs legal summarization, and they should be established before building. They are needed because judging summary quality is notoriously challenging. Unlike many other natural language processing tasks, summary evaluation often has no clear-cut, objective metrics. It can also be highly subjective, as different readers value different aspects of a summary.